A root-only managed settings file that the operating system won't let Claude Code read doesn't stop the session in v2.1.285 or later. Claude Code starts anyway, and the policies from that source aren't applied. An unparseable managed source has a different outcome, an exit at startup with its own message identifying which source failed. Neither case yields `Unable to read managed policy settings.`, which is for a deployed source that couldn't be read for another reason, such as an I/O error, when no other admin source supplies a policy.